**Q: I assumed `scheduled_at` on a Managed Agents deployment run was the local time the job really kicked off. Is that right? I also want to use it for deduplication.**

The first assumption is off on two counts. In the Claude API's Managed Agents beta, `scheduled_at` inside a scheduled run's `trigger_context` is a UTC instant: the moment the cron expression matched in the configured timezone. It is also taken before jitter is applied, so it marks the schedule match rather than the jittered firing time. The separate `created_at` field gives the time the run record was persisted.

Deduplication works well for scheduled runs. At most one run is recorded per (`deployment_id`, `scheduled_at`) pair, so that pair identifies a scheduled run. Manual runs have no `scheduled_at` value.